**The Verification Portal shows no ZDR terms for us. Now what?**

Confirm the location first. Terms for offering zero data retention (ZDR) to your end customers (your own customers) are listed under **Platform Zero Data Retention terms** in Anthropic's Verification Portal at https://portal.anthropic.com/programs/platform-terms. For an organization on Claude Platform on AWS or Claude Models on Google Cloud (Anthropic managed), open the portal from the Claude Console.

If nothing appears there, ask your account team three things: whether you can offer ZDR, which terms apply, and how to accept them. Companies with no account team ask the Anthropic sales team at https://claude.com/contact-sales. Also, if you accepted ZDR terms earlier, ask your account team whether you need to accept new ones.